In a first attempt at a dog-grooming scheduler, the developer tries to kick off a run in one step, before defining the assistant that will talk to the salon's calendar tool server. The order needs to be the other way around.

A Claude Managed Agents session needs an agent that already exists. The agent, with its MCP server (the calendar tool server) declared, is created first through `POST /v1/agents`, which returns an ID such as `agent_abc123`. The session can then name that agent with the plain ID string. This is the raw HTTP body for `POST /v1/sessions`, sent with the beta header `anthropic-beta: managed-agents-2026-04-01`:

```json
{
  "agent": "agent_abc123",
  "environment_id": "env_abc123",
  "async_tools": { "type": "enabled" },
  "vault_ids": ["vlt_abc123"]
}
```

`vault_ids` attaches the vault that holds the credentials for the server's URL. An object form of `agent` also exists: `{"type": "agent", "id": "agent_abc123", "version": 1}`.